`Annotated[type, "description"]` sets a field's description in the input schema of a tool defined with `tool()`, the MCP tool decorator in Claude's Python Agent SDK. The wrapper applies to two of the schema forms, the simple type mapping and the TypedDict class. In a TypedDict it looks like this:

```python
from typing import Annotated, TypedDict


class ForecastArgs(TypedDict):
    latitude: Annotated[float, "Latitude coordinate"]
```

The `latitude` field has type `float` and the description "Latitude coordinate".